An empty memory can be created in a Claude API memory store (beta) by sending an empty string as the text:

```json
{
  "content": "",
  "path": "/projects/foo/notes.md"
}
```

A memory is a text document at a path, so the Create a Memory request body describes those two things. The UTF-8 text goes in `content`, whose type is string or null, and the location within the store goes in `path`, which is a string.